**Questions developers get wrong about Zoom bot authentication**

The answers here reflect the bot-authentication reference in the Meeting SDK skill of the Zoom plugin for Claude (anthropics/knowledge-work-plugins).

*Are JWT signatures going away?*
No. What is deprecated is the JWT App Type, a Zoom app type for REST API authentication. The JWT signature, generated from SDK credentials to authenticate the Meeting SDK, remains required, and apps should keep using it.

*Does a ZAK (Zoom Access Key) token have to come from someone in the meeting?*
It does not. The ZAK of any Zoom account works, so a single service account can serve the purpose.

*Can a bot send a ZAK and an OBF (On-Behalf-Of) token together?*
They are mutually exclusive. A Web SDK call to `ZoomMtg.join` includes either `zak` or `obfToken`, next to `signature`, `sdkKey`, `meetingNumber`, `passWord` and `userName`.

*What if the OBF token's user has not joined yet?*
An OBF token requires that user's presence, so the fix is retry logic. The reference's `joinWithRetry` example attempts `ZoomMtg.join` up to 5 times by default. It waits 3 seconds after each `MEETING_FAIL_AUTHORIZED_USER_NOT_INMEETING` error and rethrows any other error without retrying.

*Where does a headless Linux bot start?*
The official sample repository is `zoom/meetingsdk-headless-linux-sample`, launched with `docker compose up`. In its `sample.config.toml`, `client_id` and `client_secret` belong under `[credentials]`, while `[meeting]` takes a `join_url` or else a `meeting_id` plus `password`. An optional `zak_token` covers authenticated joins, and an optional `obf_token` covers external meetings.